**If I turn off "Help Improve Claude", my old chats get pulled out of the models too, right?**

That's only partly right. On a consumer account such as Claude Free, Pro or Max, turning off "Help Improve Claude" makes Anthropic stop using your previously stored chats and coding sessions in future model training runs. It doesn't reach backward, though. Your data is still included in any model training that has already started, and in models that have already been trained.

So the setting affects old conversations only as far as upcoming training runs are concerned. Separately, conversations flagged by Anthropic's safety classifiers may still be used for trust and safety purposes with the setting off.